In Hana's codebase, a shared factory function builds the Claude agent loop, while the five-second time limit belongs to the web handler that uses it later. She has been threading a controller through several layers of function arguments just so that it exists when the loop is constructed.

That plumbing is unnecessary with the Anthropic TypeScript SDK. Its beta tool runner, returned by `anthropic.beta.messages.toolRunner()`, accepts an abort signal at creation, but the signal can also be set or updated afterwards with `runner.setRequestOptions()`. Hana's handler can attach its own `AbortController` to the runner that it receives:

```ts
const controller = new AbortController();
runner.setRequestOptions({ signal: controller.signal });
setTimeout(() => controller.abort(), 5000);

const finalMessage = await runner;
```

The tool runner passes its abort signal to API calls and to the `run` methods of tools.